Priya runs internal tooling at a logistics company and wants a daily tally of the artifacts her colleagues create with Claude, separated by kind and by whether they were shared. Before she designs a spreadsheet, she needs to know what a single row of that data stands for.

The Analytics reference of the Claude platform's organization API answers this with the `AnalyticsArtifactActivity` object. Each object holds artifact-creation activity for one bucket on a given day, and a bucket is defined by a pair of values: `artifact_type` and `is_shared`. One object therefore covers one type of artifact, either shared or private, on one date. Priya can give her spreadsheet a column for the day, a column for `artifact_type` and a column for `is_shared`, and treat every `AnalyticsArtifactActivity` object as the creation activity for that combination.